**Worked example: a newsletter writer turns a rubric into a Claude skill**

A content writer drafts a weekly newsletter with Claude and asks a colleague to read each issue. That matches what Anthropic found when it interviewed 129 Claude Academy participants about checking Claude's work: writing leaned on domain knowledge and a peer's careful read for fit, while code usually involved tests and research relied on cross-checks against sources and second opinions.

The report on that study recommends building tests for the work a person produces most often, in any field. For a writer that means rubrics for voice, tone, and format, just as a lawyer could define policies and rules for generated contract language. The writer uses the report's sample prompt to make her rubric a reusable skill that she can share with colleagues.

The prompt tells Claude to open with one round of four or five short questions. She answers who reads the newsletter, what separates a great issue from an okay one, how issues usually go wrong, and what error would embarrass her most. She attaches a good issue, which the prompt says to read before drafting. Claude is then to write five to eight questions specific to her work, the most important first. Because she gave no word limit, none belongs in the check: the prompt forbids numbers, thresholds, or rules she didn't supply.

She reviews the skill, and it is run once on her example. The prompt specifies a visual scorecard published as an artifact, with a verdict at the top naming the single most important fix, a one-row strip marking each question pass, fail, or flagged, and a row per question holding the status, the quoted line, and one concrete fix. In chat she gets two lines, the verdict and the counts.